**Our app already routes everything through Python's `logging`. Will the Anthropic SDK's logs need a separate system?**

They won't, because the Anthropic Python SDK writes its logs through that same standard `logging` module. What you need is the switch that enables them, and that is an environment variable called `ANTHROPIC_LOG`. Give it the value `debug` or `info` in the environment of the process that runs your app:

```bash
ANTHROPIC_LOG=info python app.py
```

For the other level, run `ANTHROPIC_LOG=debug python app.py`. The code that creates your client, such as `anthropic.Anthropic()`, stays exactly as it is.